**A pairing conversation about who does what in Claude Managed Agents**

Noor maintains a build-repair agent written as a Messages API loop. Teo has already moved an agent to Claude Managed Agents, a beta feature.

**Noor:** My loop runs the agent's shell commands in a container I set up myself. Where does that go?

**Teo:** You stop provisioning it. Each session has a sandbox that takes care of bash, file operations and code execution, and the built-in tools run in there automatically.

**Noor:** Then my process never executes a tool?

**Teo:** Only custom ones, such as your function that posts to the build tracker. You declare it with JSON Schema. When an `agent.custom_tool_use` event shows up on the session's event stream, your client runs it. You no longer walk through `tool_use` blocks and return `tool_result` messages in a request loop.

**Noor:** And my messages list?

**Teo:** The session holds the history server-side, so you trade events with it and resend nothing. Sessions are stateful, and a transcript stays until you delete it. Managed Agents isn't eligible for zero data retention, ZDR, apart from self-hosted Managed Agents under Legacy ZDR.

**Noor:** What is left for me to decide?

**Teo:** The system prompt and the model, which are the same fields placed on the agent definition. You also own the custom tools and the web search and web fetch settings. If the agent needs background on your build system, inject it through the system prompt, file resources or skills.